If your GitHub organization is still missing the Claude GitHub App, the setup flow that brings Claude into Slack shows a step for installing it, and the person who installs it is an owner of that GitHub organization. Nothing forces the install to happen then, since both the app and the repository grants can wait until afterward. In Claude Tag setup (Team and Enterprise plans), this skippable second step is named Connect GitHub.